# How to Fix Error 2 (Internal_Error) When Subscribing to Zoom Video on Windows

**Symptom.** A Windows application built on the Zoom Video SDK calls `user->GetVideoCanvas()->subscribeWithView(hwnd, aspect, resolution)` from its `onUserJoin` callback and gets back Error 2 (Internal_Error).

**Cause.** The video-rendering example in the Zoom plugin, part of Anthropic's knowledge-work-plugins repository, attributes this result to the user's video not being ready at that point.

**Fix.**

1. Move the subscription logic to `onUserVideoStatusChanged`. Change the first parameter as you do so: `onUserJoin` receives an `IZoomVideoSDKUserHelper*`, while this callback receives an `IZoomVideoSDKVideoHelper*`. Both take an `IVideoSDKVector<IZoomVideoSDKUser*>*` user list as well.
2. Look up the local user with `g_sdk->getSessionInfo()->getMyself()`. Iterate over the list using `GetCount()` and `GetItem(i)`, and skip the local user, whose self video is handled separately.
3. For every remaining user, read a `ZoomVideoSDKVideoStatus` from `user->GetVideoPipe()->getVideoStatus()`. Subscribe when `status.isOn` is true. Otherwise the video has been turned off, so unsubscribe.

The Zoom plugin's version of the finished handler reads as follows:

```cpp
void onUserVideoStatusChanged(IZoomVideoSDKVideoHelper* helper,
                               IVideoSDKVector<IZoomVideoSDKUser*>* userList) override {
    IZoomVideoSDKUser* myself = g_sdk->getSessionInfo()->getMyself();

    for (int i = 0; i < userList->GetCount(); i++) {
        IZoomVideoSDKUser* user = userList->GetItem(i);

        // Skip self (handled separately)
        if (user == myself) continue;

        // Check if video is actually on
        ZoomVideoSDKVideoStatus status = user->GetVideoPipe()->getVideoStatus();
        if (status.isOn) {
            // NOW it's safe to subscribe
            SubscribeToUser(user);
        } else {
            // Video turned off - unsubscribe
            UnsubscribeFromUser(user);
        }
    }
}
```